A university robotics lab runs its experiment-logging agent on the lab's own machines and wants it to remember rig calibrations from week to week. The developer assumes that self-hosting needs some separate setup for persistent notes.

It does not. In Claude Managed Agents, memory stores (beta) are collections of text documents that outlive a session, and they are attached identically for cloud and self-hosted environments: an entry of type `memory_store` in the `resources` array at session creation. Self-hosted environments are stricter in one way, because `memory_store` is the only resource type they accept. File resources cannot go in that array.

The platform matters too. On Claude Platform on AWS, sessions on self-hosted environments can't attach memory stores. On Claude Models on Google Cloud (Anthropic managed), memory stores aren't supported for self-hosted sessions either. The lab should confirm its platform before designing around this.